**Q: Beginner here. I called `client.beta.messages.thread(...)` in Python and nothing came back from Claude. Did I miss a step?**

That's expected: building the message thread helper (beta, Python `anthropic` 2.2.0 or later) sends no request. The first `thread.send(...)` creates the thread on the Messages API, and every later call continues it. Replies are read through their `content` blocks, like any other message.

```python
import anthropic

client = anthropic.Anthropic()

thread = client.beta.messages.thread(
    model="claude-opus-5-6",
    max_tokens=16000,
    cache_control={"type": "ephemeral"},
    system="You are a patient chess coach.",
)

thread.send({"role": "user", "content": "I keep losing in the opening."})
reply = thread.send({"role": "user", "content": "What should I practice first?"})

for block in reply.content:
    if block.type == "text":
        print(block.text)
```

The `cache_control` argument is optional and caches each turn; a thread does no caching for you otherwise.